**EvenUp on Claude Opus 4.8**

EvenUp said that Claude Opus 4.8 delivered a new level of reasoning, reliability and long-context performance for PI law. In EvenUp's view, PI law presents some of the toughest challenges for AI, because it calls for reasoning across large volumes of medical records and billing data, identifying critical facts and executing complex workflows with consistency and accuracy. EvenUp adds proprietary PI data, domain expertise and purpose-built workflows on top of the model.